**How do I get past "Fast mode unavailable due to network connectivity issues" in Claude Code? And would the workaround override an admin who turned fast mode off?**

That message means Claude Code's availability check for fast mode, the high-speed option on the Anthropic API, failed. You have two fixes. The first is to allowlist direct egress to `api.anthropic.com`, the host that the check contacts. The second is an environment variable:

```bash
export CLAUDE_CODE_SKIP_FAST_MODE_NETWORK_ERRORS=1
```

With it set, Claude Code treats a failed check as if fast mode were available. It won't override your admin: a "disabled by your organization" response is still honored. The variable changes only the client-side check, so if the API rejects a fast request because the organization disabled fast mode, Claude Code retries at standard speed and turns fast mode off.